The `type` string of Claude's web search tool selects one of three feature levels:

- `web_search_20250305` performs basic web search.
- `web_search_20260209` introduces dynamic filtering, where Claude runs code to drop irrelevant results before they reach the context window.
- `web_search_20260318` keeps dynamic filtering and adds response inclusion control for agentic workflows.

The two newer versions carry a data handling caveat: because of dynamic filtering, they are not eligible by default for Legacy ZDR (Zero Data Retention), EFS ZDR or HIPAA readiness.